**Lecture notes: how a key resolves to one transparency log**

A request to the Access Transparency transparency log (beta), the signed event log in the Compliance API, always reads the log of exactly one organization. Three questions determine what comes back.

**Is the key acceptable?** A request with no key, or with a key that is neither a Compliance Access Key nor a Console Admin API key, receives `404`. An invalid, deactivated or expired key receives `401`. One lacking the scope receives `403`. The scope is `read:compliance_activities`, shared with the Activity Feed, and nothing further gates the log: a feed-reading key for the organization or its parent sees all of it, event fields in entry bundles included.

**Which organization?** The `organization_id` query parameter takes an `org_...` tagged ID or the organization UUID. Organization-level keys may skip it, or name only themselves. Parent-organization keys must name one enrolled child every time:

```bash
curl --fail-with-body -sS \
  "https://api.anthropic.com/v1/compliance/transparency_log/checkpoint?organization_id=$CHILD_ORG_UUID" \
  -H "x-api-key: $ANTHROPIC_COMPLIANCE_ACCESS_KEY" \
  -H "anthropic-version: 2026-10-21"
```

Dropping the parameter from this parent-key call, or sending a malformed value, produces `400`.

**Is there something to read?** A valid key gets `404` when the position it asked for is unavailable or when it has no readable log. The second case hides three causes that are deliberately made to look alike: the organization is outside the key's scope, it does not exist, or its log has not been created yet.

Disenrollment is absent from that list. If the child above stops using Access Transparency, nothing is deleted and the same request keeps returning its checkpoint. Should Access Transparency be enabled for it again, that same log continues.